Halfway through building a booking feature, a backend engineer at a hotel chain discovers that a file nobody listed also has to change. The approach she agreed that morning no longer describes the code. Anthropic's AI-native SDLC playbook says that when implementation departs from the plan, she should update `plan.md`, the committed implementation plan approved in Claude Code plan mode, in the same commit. It also suggests considering a hook to enforce synchronization between the plan and the implementation.

The file has to stay accurate because it has a later job. Once committed, `plan.md` joins the audit trail, and the PR review play in Stage 5 (Deploy) checks the eventual diff against it. According to the playbook, a solid plan often lets Claude complete the implementation in a single pass.